Whether a stop is temporary or permanent decides which operation to use on a Claude Managed Agents (beta) scheduled deployment, the object that runs an agent on a cron schedule. A stop that may be undone later should be a pause. A permanent one ends the schedule and locks the deployment against any further modification; that is archive, at `POST /v1/deployments/{deployment_id}/archive`. The two Python SDK calls:

```python
client.beta.deployments.pause(deployment.id)    # reversible
client.beta.deployments.archive(deployment.id)  # terminal
```